Homeowners using a renovation estimator on Claude Sonnet 5.5 ask a question, leave to measure a room, and return about 20 minutes later. Each return bills the long materials catalog as if it were new.

Claude prompt caching keeps an entry for 5 minutes by default, so these pauses outlast it. The 1-hour TTL (time to live) fits:

```json
"cache_control": {"type": "ephemeral", "ttl": "1h"}
```

Writing a 1-hour entry costs 2× the base input price. That premium pays off only when requests sharing the prefix start 5-60 minutes apart. A slow-replying user is one such case; an agentic side-task or a generation that runs past 5 minutes between reads is another.

A move to Claude Fable 5.2, Claude Fable 5.1 or their Mythos counterparts would change the answer. There, staying on the 5-minute TTL and sending a keep-alive (the previous request repeated with `max_tokens: 0`) is usually cheaper even in that window.